A few seconds of tolerance for clock skew is recommended if your authorization server looks at when a Claude Managed Agents workload authorization grant (beta, by request) was signed. That signing time is the `iat` claim, and checking it is up to you. The required test concerns the validity window of the agent's JWT: the present moment must come after the not-before time and before the expiry time, which the grant carries as `nbf` and `exp`.